For merchant-facing agents, Anthropic's commerce agents guide advises keying long-term memory by person rather than by account. Merchant logins are often shared between operators, so each operator needs their own profile. Reads from memory also have to respect that operator's permissions. The guide's example is that a store manager's agent should not recall a fact a district manager stated.